Amara's weekly Claude job is supposed to post a sprint summary through a connected tool. Three Mondays in a row the summary never arrived, yet every run in the list looks clean.

For a Claude Code cloud scheduled task, a research preview feature formerly called routines, **Succeeded** has a narrow meaning: the session ended without Claude Code reporting a failure. On the task's **History** list, such a row ends with neither **Error** nor **Cancelled**. Blocked network requests, missing connector tools, and work Claude couldn't complete don't appear on that row. They appear in the run's transcript.

She clicks one of the Monday runs to open it as a full session and reads what happened, looking for a missing connector tool or a blocked request. With Claude Code v2.1.227 or later, she can also ask about the run history from the CLI with `/schedule`, and Claude reads a run's log to explain it.